Lena, a graduate student, has a messy spreadsheet of survey answers that needs cleaning, and she keeps hunting for a special mode to switch into before asking Claude. With Claude Cowork (Pro, Max, Ultra, Team, and Enterprise plans), she can simply describe the job in any conversation. It begins as an ordinary chat, and once the work calls for running code or handling files, it moves to the cloud. One exception depends on what her message box shows. If it has separate **Chat** and **Cowork** options, she is on the legacy interface and must pick **Cowork** before describing the task. That extra selection isn't needed in the Claude in Chrome side panel, which skips it.